**The typing indicator that never stops**

Customers of a bike-repair booking assistant sometimes press stop halfway through a reply. The half-written message then pulses forever, because Jonas's code clears the indicator only when the finished message arrives.

His app uses Claude Managed Agents (beta) with previews enabled through the `event_deltas[]` query parameter. An `event_start` opens each preview, and normally the buffered event, the complete one with the same id, concludes it. When a model request ends early through an error or an interrupt mid-stream, that buffered event is never produced. The request's terminal `span.model_request_end` event closes the preview instead.

Jonas needs a second exit, shown in plain Python, where `open_previews` is his own dictionary of unfinished previews:

```python
if event["type"] == "agent.message":
    open_previews.pop(event["id"], None)
elif event["type"] == "span.model_request_end":
    open_previews.clear()
```